**Does the wording of a tool's description affect permissions in Claude Managed Agents? Mine are one-liners like "Handles tickets."**

It does when the custom tool's `permission_policy` is `auto`. That policy relies on the tool's name and description, so the description should state what the tool changes. "Handles tickets" doesn't reveal whether a call reads a ticket or closes it. Spell out the effect:

```json
{
  "type": "custom",
  "name": "close_ticket",
  "description": "Sets a support ticket's status to closed and emails the customer.",
  "input_schema": {
    "type": "object",
    "properties": { "ticket_id": { "type": "string" } },
    "required": ["ticket_id"]
  },
  "permission_policy": { "type": "auto" }
}
```

Your application must still check `evaluated_permission` on each `agent.custom_tool_use` event. Where a person must approve, or the effects can't be undone, use `always_ask`.